**Our finance person wants Claude usage and cost broken out per project. We pull reports with PHP. Can the SDK do that?**

It can from version 1.20.0 of the Anthropic PHP SDK (anthropic-sdk-php), released on 2026-12-10. That version added filtering and grouping by claude.ai Project to the usage and cost reports, so you can narrow a report to particular Projects or split it out by Project. It also added filtering and grouping by Project tag to the same reports, and it brought support for Project tags in the Admin API. Upgrade to 1.20.0 or later, then choose between grouping by individual claude.ai Project and grouping by Project tag, depending on how finance wants the numbers rolled up.